Three comparisons against consensus estimates appear among the financial items Claude is asked to watch ahead of a quarterly report: revenue (total and by segment), EPS (earnings per share), and forward guidance. Two more items complete the list, namely free cash flow and the question of whether gross, operating and net margins are expanding or contracting. Together they form the financial metrics of a company-specific "what to watch" framework, which is the second step of the earnings-preview skill in Anthropic's anthropics/financial-services repository.